Marcus manages three developer teams. The platform team is keen to let Anthropic learn from its coding sessions, and Marcus wonders whether he can switch sharing on quietly for those five people while the mobile and data teams stay as they are.

Anthropic's Development Partner Program, the optional program in which eligible organizations share their Claude Code sessions, works at the level of the whole organization. The setting applies to all members, so enrolling for the platform team would cover the mobile and data teams too. Enrollment is also visible: every member of the organization is informed that it has enrolled.

Marcus should therefore treat this as a company-wide decision and raise it with all three teams. What gets shared is limited to Claude Code input and output tokens from the first-party Claude API.